`default_config`, inside an `agent_toolset_20260401` entry, holds the settings that apply across the whole toolset of a Claude Managed Agents agent. The Python example below enables the toolset and selects the `auto` permission policy. Under `auto`, a tool call can pause until it is approved, which means the loop that streams session events must answer those pauses. Unattended runs answer `deny`, and no run should answer `allow` to every pause.

```python
{
    "type": "agent_toolset_20260401",
    "default_config": {"enabled": True, "permission_policy": {"type": "auto"}},
    "configs": [
        {"name": "web_fetch", "enabled": False},
        {"name": "web_search", "enabled": False},
    ],
}
```